**Q: How is the content-strategy brief laid out, and how long is it?**

The 30-day brief from the content-strategy skill in Anthropic's Small Business plugin has six parts:

1. **Executive summary**, in 1–2 sentences.
2. **Push hard**, the top 2–3 products, with a recommended content angle such as a case study on ROI or a how-to video.
3. **Hold steady**.
4. **Reposition or pause**.
5. **Seasonal opportunities**.
6. **Recommended offers**.

For length, the skill gives 200–400 words as its example. The brief is meant to be short and actionable rather than essay-length.